**We have a multiagent setup on self-hosted Claude Managed Agents: a coordinator delegates to a worker agent, and I've only paused the worker. My teammate says the files in the coordinator's sessions are safe too. Is she right?**

She isn't. A pause doesn't protect the `/workspace` files of a coordinator that you didn't pause. The coordinator's session isn't paused when its subagent is, and the pause also ends the sandbox of any coordinator session where the paused agent is running a command.

To bring the coordinators under the pause, pause each one whose sessions have the agent in `agent.multiagent` (`Agent.Multiagent` in C# and Go). The list of the worker agent's sessions leaves out those coordinator sessions, so look for them separately, and copy any files you need.